"The pages are small, so nothing got resized," writes a developer in a bug ticket for a seed-catalog parser whose price boxes all miss their targets. That assumption is the single most frequent reason bounding boxes from Claude fail to line up. Claude applies a visual token limit as well as an edge limit, and the token limit can force a resize on its own.

The first debugging step is to compute `⌈width / 28⌉ × ⌈height / 28⌉` for the uploaded image and compare it with the model's budget: 1,568 tokens on the standard tier, 4,784 on the high-resolution tier. The catalog pages measure 1075×1520 px. Neither side reaches the standard tier's 1,568 px maximum, yet the cost is 2,145 tokens, so a standard-tier model processed a 924×1307 version. The boxes describe that version. Pre-resizing the pages, or rescaling the returned coordinates, brings them back into place.